Two thresholds, 0.5 and 0.7, are applied when judging cell type labels transferred by a scANVI query model. Cells scoring under 0.5 are counted as low confidence, while only cells at 0.7 or above are kept in the high-confidence subset. Mean confidence and the count of cells per predicted type are checked as well. The thresholds come from `scarches_mapping.md`, the scArches reference in the scvi-tools skill of Anthropic's bio-research plugin.

```python
(adata_query.obs['prediction_confidence'] < 0.5).sum()
high_conf = adata_query[adata_query.obs['prediction_confidence'] >= 0.7].copy()
adata_query.obs['prediction_confidence'].mean()
adata_query.obs['predicted_cell_type'].value_counts()
```